**Will a Claude Cowork scheduled task reach my local folder if the laptop is asleep?**

*I want a recurring job on a folder that lives on my laptop. How do I create it, and I can shut the lid once it's scheduled, yes?*

No, the laptop needs to stay up. For a scheduled task in Claude Cowork to use a folder on your computer, the computer must be on and awake, with the Claude desktop app open, so that Claude can access the folder. As for creating the task, there are two routes: ask Claude to set up a scheduled task, or open Scheduled in the sidebar.